Marcus, a corporate trainer, typed one request asking Claude for M365 to update the layout on every slide of his 150-slide onboarding deck in PowerPoint. The app bogged down partway through.

With a large presentation, the better approach is to ask Claude to change a few slides at a time. Marcus might start with "Apply the new layout to slides 1 through 5," let that finish, then continue with the next handful. Claude for M365 sends each step to Office and waits for it to complete, and a heavy step can time out. His deck also falls in the 100 to 199 slide band, where the risk is higher and narrower requests are advised. Those bands are guides, not sharp thresholds.